**How to store a user's Slack OAuth tokens for Claude Managed Agents (Python)**

These steps use vaults, part of the Claude Managed Agents beta. A vault groups one end user's credentials for third-party services.

**1. Create the user's vault.** The `metadata` argument is optional and ties the vault to a record in your own system.

```python
vault = client.beta.vaults.create(
    display_name="Alice",
    metadata={"external_user_id": "usr_abc123"},
)
```

The returned record has an `id` of the form `vlt_01ABC...`, `type: "vault"`, the `display_name` and `metadata` you sent, and `created_at`, `updated_at` and `archived_at`.

**2. Confirm the token endpoint.** Find the token endpoint of the OAuth flow that issued the refresh token. Anthropic directs every refresh request to the URL in `refresh.token_endpoint`, and that field is fixed once the credential exists.

**3. Add the `mcp_oauth` credential.**

```python
credential = client.beta.vaults.credentials.create(
    vault_id=vault.id,
    display_name="Alice's Slack",
    auth={
        "type": "mcp_oauth",
        "mcp_server_url": "https://mcp.slack.com/mcp",
        "access_token": "xoxp-...",
        "expires_at": "2099-12-31T23:59:59Z",
        "refresh": {
            "token_endpoint": "https://slack.com/api/oauth.v2.user.access",
            "client_id": "1234567890.0987654321",
            "scope": "channels:read chat:write",
            "refresh_token": "xoxe-1-...",
            "token_endpoint_auth": {
                "type": "client_secret_post",
                "client_secret": "abc123...",
            },
        },
    },
)
```

With the `refresh` block present, Anthropic obtains a new access token on your behalf once the current one expires.

**4. Don't plan on reading the secrets back.** The `access_token`, `refresh_token` and `client_secret` values above are sensitive, write-only fields, and no API response includes them. The same rule covers `token` and `secret_value`, which other credential types use.